**Decision guide: can a team trace Claude requests with OpenTelemetry?**

A team that calls Claude and wants those calls to appear in its traces can work through three questions. They follow Anthropic's announcement that OpenTelemetry for the Claude Platform is generally available.

**1. Where does the team use Claude?**
OpenTelemetry tracing became generally available on the Claude Platform. Anthropic specified that this includes Claude Platform on AWS and Claude Models on Google Cloud (Anthropic managed). A team working on the Claude Platform, including either of those two offerings, falls within the announcement.

**2. Is the team's observability tool compatible with OpenTelemetry?**
An observability tool is the software in which a team inspects traces. According to Anthropic, the Claude Platform's tracing "works with any OpenTelemetry-compatible tool." The condition to check is therefore compatibility with OpenTelemetry. If the tool the team already runs meets that condition, the team can trace Claude requests there, which is the stated purpose of the feature: developers trace Claude requests in the observability platform they already use.

**3. Where does the team find setup instructions?**
Anthropic said that setup guides come from its partners, so those partner guides are the place to look when connecting a tool.

| Question | Answer from Anthropic's announcement |
|---|---|
| Release status | Generally available |
| Offerings named as included | Claude Platform on AWS; Claude Models on Google Cloud (Anthropic managed) |
| Tool requirement | Any OpenTelemetry-compatible tool |
| Setup guides | From Anthropic's partners |